Managing the people, seats, and settings of an organization in Claude for Government takes one of two roles. The first is called Owner. The second matches it and adds a few safeguards on top, and its name is Primary Owner. Ownership does not include a seat for using Claude, since administrative access and Claude usage are granted separately.